A cleanup job for a chemistry-homework helper deleted agent sessions without archiving them, and a few disks never went away. For self-hosted Claude Managed Agents on Google Kubernetes Engine (GKE), the manual fix has three steps. Other clusters use `sandboxclaims` in place of `sandboxes`.

First, search the dispatcher's log and read the ID after `session_id`:

```bash
kubectl -n cma logs deployment/cma-dispatcher --since=6m \
  | grep "could not check the claim's session" | grep "403 Forbidden"
```

Second, with the server's port forwarded and `ANTHROPIC_API_KEY` set, prove that the session is gone:

```bash
ant --base-url http://127.0.0.1:8400 beta:sessions retrieve --session-id <session-id>
```

Continue only on `404 Not Found` with `Session not found`. A printed session is still alive, so stop there.

Third, delete the object that owns the volume:

```bash
kubectl -n cma delete sandboxes -l anthropic.com/session-id=<session-id>
```

This removes the session's files unless the storage class's reclaim policy is `Retain`.